Giving a group of photos a warm, consistent, and cinematic look is one task suggested in the Claude marketplace, under the label "Batch edit your photos." A user is invited to try asking, "Batch edit these photos — make them warm, consistent, and cinematic." The plugin offered for this job is Adobe for Creativity, a collection of Adobe Creative Cloud tools for images, vectors, design, and video.